`sshClientPath` is a beta setting for third-party (3P) deployments of Claude Desktop, added in v1.46388.1 on 2026-09-04. Its value is the absolute path of the OpenSSH program that the app runs for SSH sessions. When the setting is left unset, the app uses the first `ssh` it finds on the user's PATH.